WIF, short for Workload Identity Federation, works on GitHub Actions as a token exchange in three steps. First, the workflow run asks GitHub's hosted issuer, `https://token.actions.githubusercontent.com`, for a signed identity token, which every run is able to request. Second, the workflow trades that GitHub token for an Anthropic access token with a short lifetime. Third, the CI jobs present the Anthropic access token when they call the Claude API. The GitHub token serves as the input to the exchange, and the Anthropic token is the credential used on Claude API requests.